**Q: My understanding is that claude-automation-recommender suggests MCP servers for more than databases, including things like library docs and Slack. Have I got that right?**

You have. MCP servers are external tool integrations, and the decision framework in the claude-automation-recommender skill, from the claude-code-setup plugin, lists five situations that call for one. The first is external service integration, meaning databases and APIs. The second is documentation lookup for libraries and SDKs. The third is browser automation or testing. The fourth is team tool integration, with GitHub, Linear and Slack as the named examples. The fifth is cloud infrastructure management. Library docs fall under the second case and Slack under the fourth.